A developer at an architecture firm has wired up meeting summaries and meeting Q&A separately in the firm's Windows client. The partners now want one switch on the toolbar that covers every AI feature together, and he cannot find it on either helper object.

In the Zoom Meeting SDK for Windows, global AI Companion controls belong to the main controller, `IMeetingAICompanionController`. According to the partner-built Zoom plugin in Anthropic's knowledge-work-plugins repository, the controller comes from the meeting service:

```cpp
IMeetingAICompanionController* aiCtrl = meetingService->GetMeetingAICompanionController();
```

The summary and query helpers sit one level below it and each handle a single feature. Operations that span all features, such as `TurnOffAllAICompanions` and `TurnOnAllAICompanions`, are called on `aiCtrl` itself. AI Companion features require a meeting in progress (`MEETING_STATUS_INMEETING`) and the feature enabled in Zoom account settings.